**Host platform requirements for Claude Desktop SSH remote sessions**

SSH remote sessions in Claude Desktop run a remote server and the Claude Code engine on a host, and that host needs a supported platform:

* Linux or macOS on x86_64 or arm64, or Windows on x64 or arm64
* A POSIX shell, or PowerShell on Windows
* `git` on the path, for git features

Claude Code's own system requirements apply to the host in addition to this list.